Consider a company that calls the Claude API in two ways: for its own use, and inside a service sold to outside customers. Its own usage needs no per-customer record. The service is different, because it puts Claude in front of people outside the company, just as a gateway, a router or a reseller does. That kind of offering is what Claude Platform user profiles are meant for.